**Q: Can a link reopen a specific old Claude Code session in VS Code? And what happens with a bad ID?**

It can. The URL `vscode://anthropic.claude-code/open` opens a Claude Code tab in VS Code, and its optional `session` query parameter takes the ID of a session to resume. Replace the placeholder with your session's ID:

```text
vscode://anthropic.claude-code/open?session=<session-id>
```

The session has to come from the folder that's open in VS Code. If the session isn't found, a fresh conversation starts. When a link gives you an empty conversation, check the ID and check which folder VS Code has open.